Code with Claude: Extended Tokyo, scheduled for 11 June 2026, was free to attend in person. Anthropic stated, however, that space was limited. Because of the demand for in-person attendance at Code with Claude, invites to the Extended day were made to existing applicants. The day itself was meant just for independent developers and early-stage founders.